**Q: Why would network transfer be a cost of EFS at all? The bucket is ours and it never leaves our account.**

Anthropic reads and writes your bucket from its own regions, and that can affect what you pay for network transfer. Anthropic doesn't charge for Enterprise Frontier Safeguards (EFS, in beta) itself; the bill comes from your cloud provider and covers storage, reads, writes, key operations, and any applicable network transfer. On Claude Platform on AWS, Anthropic recommends setting the workspace's **AWS region** to `us-east-2` to avoid network transfer costs. That is a recommendation and not a requirement, but the workspace region can't be changed later, so choose it with care.